**Running and grading one test case**

For each test case in a prompt evaluation, the prompt is run, its output is sent to a model grader, and the grade's score and reasoning are kept. In Python, with `run_prompt` producing the output and `grade_by_model` asking an AI model to evaluate it:

```python
output = run_prompt(test_case)
model_grade = grade_by_model(test_case, output)
score = model_grade["score"]
reasoning = model_grade["reasoning"]
```

The results are then returned in a dictionary keyed by "output", "test_case", "score" and "reasoning". Claude Academy's course on Claude with Google Cloud's Vertex AI wraps these steps in a function named `run_test_case(test_case)`.